**`ids[]` as a lookup mode of the Files API list endpoint**

`ids[]` switches the Claude Files API list endpoint from browsing to lookup. The caller names particular files by repeating their IDs as query parameters, with a ceiling of 100 IDs per request. Everything comes back in one response, so the `next_page` cursor, which normally points to further results, is `null`. The two paging controls of the list endpoint, `page` and `limit`, can't be sent in a request that uses `ids[]`.